**Keeping raw base64 out of the conversation**

Raw base64 used to land in the conversation context when an MCP tool returned audio, an Office document or a PDF. The replacement behavior decodes the bytes and writes them to disk as a file carrying the correct extension. Binary responses retrieved by WebFetch are likewise saved, next to the summary it produces. This improvement to MCP binary content handling was part of Claude Code 2.1.69.